**Troubleshooting: a Claude workspace can't use a workspace-limited AWS KMS key**

*Situation.* Your organization uses an AWS KMS key as its customer-managed encryption key (CMEK) on Claude Platform. The key policy's `AllowAnthropicCMEKCrypto` statement has been limited to specific workspaces, and one workspace can't use the key.

*Check the list.* A limited policy names workspaces by compartment ID, and a workspace that isn't named is shut out. Fetch the workspace with the Get Workspace endpoint, take its `compartment_id`, and compare it with the IDs in the policy. The statement must carry the compartment ID of every workspace that uses the key, along with your Anthropic organization ID. In a Claude Enterprise organization there is only one compartment ID to compare. It is shown on your key under **Encryption keys** on the Data and privacy page (https://claude.ai/admin-settings/data-privacy-controls), within **Organization settings** in claude.ai.

*Check the sequence.* The ID has to be in the policy ahead of attaching the key. When the workspace is new, create it with no key, add its compartment ID to the policy, and then attach the key.

*Save the corrected policy.* In the AWS KMS console (https://console.aws.amazon.com/kms), open the key and select the **Key policy** tab. Some views show **Switch to policy view**; click it if present. Then click **Edit**, put the corrected key policy in place of the existing JSON, and finish with **Save changes**.